# Pull request description: clean up the headers in our Claude API wrapper

**Summary.** Our wrapper builds direct HTTP requests to the Claude API. It authenticates with a Developer API key that is scoped to the organization. This change corrects its headers.

Before:

```
x-api-key: <Developer API key>
content-type: application/json
```

After:

```
Authorization: Bearer <Developer API key>
anthropic-workspace-id: wrkspc_01AbCdEfGhJkLmNpQrStUvWx
anthropic-version: 2026-10-21
content-type: application/json
```

**Why the credential moved.** A Developer API key is accepted in either header, so the old line was valid. `x-api-key` is the legacy fallback for `Authorization`, though, and it can't carry an access token. With the credential in `Authorization: Bearer <token>`, one code path works for a Developer API key and for an access token. `Authorization` is required unless `x-api-key` is set.

**Why the workspace header was added.** An organization-scoped Developer API key needs `anthropic-workspace-id` to name the workspace that the request runs in. The ID above is an example, so substitute ours.

**Why the version header was added.** Both `anthropic-version` and `content-type: application/json` are required on direct HTTP requests that call Claude, and the wrapper sent only the second. The value `2026-10-21` is an example of an API version.

**Follow-up.** An official Anthropic client SDK would send the authentication, version and content-type headers for us. It would also format requests and provide built-in retries and error handling, streaming, type-safe requests and responses, timeouts and connection management. We would still pass `anthropic-workspace-id` ourselves while we use this key.